**Telling a looked-up answer from a remembered one**

Beatriz runs workshops for new developers. During a demo she asks Claude Code a question after connecting a docs search service, and an attendee objects that Claude might simply have known the answer already.

The session output settles the question. The service is an MCP (Model Context Protocol) server, and each call to one of its tools is labeled in Claude's output with the server's name. Beatriz registered the Claude Code documentation server as `claude-code-docs`, so she points to the tool call carrying that label. It confirms the answer came from the MCP server rather than from Claude's built-in knowledge. Her demo prompt was:

```text
Use the claude-code-docs server to look up what MCP_TIMEOUT does
```

She also warns attendees that Claude Code may ask for permission the first time Claude calls the server, and that they should approve the request if it appears.